Access Transparency, the Claude Platform feature that records human access to your data by Anthropic personnel, covers the Claude API at `api.anthropic.com`. Prompts, completions and data directly embedded in API inputs are included. Claude Code is covered as well when it uses an API key, since its API traffic counts as Claude API traffic. Coverage means that human access to content from the surface generates `anthropic_access` events on the Compliance API Activity Feed.